**Q: We've got two projects starting on the Claude Platform: a multi-step agent and a bulk extraction job whose results we validate automatically. Same model for both?**

Probably not. For the agent, begin with the newest Claude Opus model at its default effort, which is the suggested starting point for most agent workloads, then measure it on your own tasks before you commit.

The bulk job matches the profile for Claude Haiku 5.5, the lowest-cost of the newest models Anthropic measured. Haiku 5.5 suits work that is high-volume or latency-sensitive and whose outputs can be checked, and your automatic validation supplies that check. Try it first there. In both projects, judge the result by cost per completed task, since failed attempts are billed too.